Prompt chaining runs a task as sequential steps with separate prompts. Anthropic's article "Best practices for prompt engineering for 2026" (November 10, 2025) recommends it in five cases: a complex request needs breaking down into steps, iterative refinement is needed, the work is multi-stage analysis, intermediate validation adds value, or a single prompt produces inconsistent results. The article's example has three prompts. The first summarizes a medical paper, the second reviews that summary and provides graded feedback, and the third improves the summary based on the feedback.